The `data/` directory holds the private keys and certificates of a Docker Compose MCP tunnel deployment on Claude Platform (research preview). In the programmatic flow the tunnel token is there too, at `data/tunnel-token`; in the manual flow it lives in the shell environment. Teardown deletes the stored files:

```bash
sudo rm -rf data
```

Neither `config/` nor `docker-compose.yaml` contains secrets, so both can be kept for re-provisioning or removed.